Jonas, a helpdesk administrator at a Claude Enterprise organization, copied a role identifier from an old chat message into his lookup command. The answer was HTTP status 404, and he wants to know how to read that result.

He called Get RBAC Role, the beta Claude API endpoint `GET /v1/organizations/rbac_roles/{rbac_role_id}`, which retrieves one role-based access control (RBAC) role and belongs to an API limited to Claude Enterprise organizations. The endpoint can return status 404 with `error.details.error_code` set to `rbac_role_not_found`. Jonas should open the response body and check that field, since the endpoint can also return the Claude API's general HTTP errors.

When the code is `rbac_role_not_found`, the next thing to examine is the `rbac_role_id` he placed in the path. For comparison, the ID in Anthropic's example response is `rbac_role_016J8xVtKpDq3Wy9ZmN2hR4s`.